**Deciding whether to wake the server team**

An airline catering company's support developer hears that some prompts to Claude failed their check overnight. She must choose between paging the team that runs the screening server and leaving them asleep.

Inference hooks, the Claude Enterprise feature that asks your AI security server for an allow or deny verdict, list failures under **Recent errors** on their settings page. Each entry has a time, an error type and a category. `webhook_error` means a problem with your endpoint or the connection to it. `relay_error`, paired with `DlpWebhookRelayError`, means the failure was inside Anthropic's systems. Your server usually wasn't contacted, and the error doesn't count toward the circuit breaker that stops enforcement.

Look soon: only the 10 most recent failures are kept, and the list clears an hour after the last one. Entries never contain request content or your endpoint URL.